Users recognize a blockchain transaction by its hash, so the hash is what appears whenever a transaction is mentioned to them during invoice or bill matching. The later mutation still needs an internal identifier, which Claude holds without displaying it. Under the `tres-invoice-bill-matching` skill of the TRES Finance plugin for Claude Code, that hidden value is the sub-transaction's `subTxId`, and the skill's rule is that such internal IDs are never shown since they mean nothing to the user.